# Session state and customization in Claude Code

Some Claude Code choices depend on the state of the current session as well as on what the user asks for. Output styles, renderer changes and restarts show three kinds of dependency: which settings the session loads, how a request arrives, and what is running.

**Which settings are loaded.** Claude Code stores output styles in local settings, in the file `.claude/settings.local.json`. Not every session loads that file. In a session that doesn't, Claude Code shows:

```
Output styles are saved to local settings (.claude/settings.local.json), which this session doesn't load
```

**How the request arrives.** Custom output styles carry a further restriction. They can't be chosen over Remote Control, and they can't be chosen from a relayed message. An attempt by either route returns:

```
Custom output styles can't be selected over Remote Control or from a relayed message
```

These two output style errors point at different obstacles. The first is about a settings file that the session doesn't read, and the second is about the channel that carried the selection.

**What is running.** Background work blocks two operations. A renderer change is refused with `Cannot switch renderers while work is running in the background`, and a restart is refused with `Can't restart while work is running in the background`. Renderer changes have one more refusal, `Cannot switch renderers in this session`, whose wording refers to the session and says nothing about background work.

A reader who meets one of these five messages can tell the dependency from its wording: a file path, a delivery route, background work, or the session itself.